**If I share a Claude artifact with my whole company, only the people I send the link to will actually see it, right?**

No. An artifact is the doc, deck, design, or other work Claude builds beside your chat, with its own shareable page. On Claude Team and Enterprise plans you can share one with everyone in your organization, and once you do, anyone in that organization can open it, including people who never got the link from you. Read through what the artifact contains before you pick that setting. When only a handful of colleagues should see it, click Share at the top right of the artifact and share it with just those people instead of the whole organization.